Two things must be supplied to create an organization webhook endpoint in the Claude API (beta, header `anthropic-beta: webhooks-2026-10-07`): where deliveries go and which events to send. The destination is a non-empty HTTPS address passed as `url`, and the selection of one or more event types is passed as `enabled_events`. A short label can be added as `name` and longer notes as `description`, though neither is required. All four go in the body of `POST /v1/organizations/webhooks`.

```json
{
  "enabled_events": ["user_profile.enforcement_action_opened"],
  "url": "https://example.com/anthropic-webhooks",
  "name": "Enforcement actions"
}
```